Oskar, a machine learning intern, had Claude generate a list of test tasks in his notebook. The list exists only in a Python variable, so he has been copying the printed output into a note in order to reuse it tomorrow.

Writing the list to a file removes that chore. Claude Academy's "Building with the Claude API" course saves its generated evaluation dataset, the list of inputs for testing a prompt, so that it can easily be loaded later during evaluation:

```python
with open('dataset.json', 'w') as f:
    json.dump(dataset, f, indent=2)
```

Here `dataset` is the parsed list of task objects that Claude generated, and `indent=2` formats the JSON with two-space indentation. The code creates `dataset.json` in the same directory as the notebook. When Oskar is ready to evaluate his prompt, his tasks are waiting in that file.